A product manager was pulled into a meeting halfway through setting up the `product-legal` plugin from anthropics/claude-for-legal and wonders whether he must start over. The `cold-start-interview` skill decides by reading `~/.claude/plugins/config/claude-for-legal/product-legal/CLAUDE.md`. If the file does not exist, Claude starts the interview. If it contains `<!-- SETUP PAUSED AT: -->`, Claude greets the user and offers to resume from that section, which is his case if his file holds that comment. When there are `[PLACEHOLDER]` markers but no pause comment, the template was never completed, so Claude offers to start fresh or to resume where the placeholders begin. A fully populated file, with neither placeholders nor a pause comment, counts as configured, and the interview is skipped unless he passes `--redo`.